**Total beginner here. Could someone give me a command I can paste in a terminal to see a Message Batch on the Claude API?**

Set two environment variables first: `MESSAGE_BATCH_ID` with the ID of your batch, and `ANTHROPIC_API_KEY` with your API key. Then run:

```bash
curl https://api.anthropic.com/v1/messages/batches/$MESSAGE_BATCH_ID \
    -H 'anthropic-version: 2026-10-21' \
    -H "Authorization: Bearer $ANTHROPIC_API_KEY"
```

This is a GET request to the Retrieve a Message Batch endpoint. The first header names the API version, `2026-10-21`, and the second sends your key as a bearer token. You get back JSON describing the batch, including `processing_status` and `results_url`. The endpoint is idempotent, so you can rerun the command to poll for completion. Claude Platform on AWS and Google Cloud (Anthropic managed) use different URLs and credentials.